**Waiting in Claude Code agent teams**

An agent team is a group of Claude Code instances in which one session, the lead, assigns tasks and the others, the teammates, carry them out independently. The feature is experimental. A team can appear idle for several unrelated reasons, and three kinds of waiting call for different responses.

The first kind is the retry delay. When an API request fails, an in-process teammate waits before trying again. Communication inside the team shortens this wait: once the lead or a fellow teammate sends it a message, the teammate wakes and retries at once, without sitting through the full delay.

The second kind is a blocked task. Some tasks depend on others, and a teammate sometimes fails to mark its task as completed. The recorded status then lags behind the real state of the work, and dependent tasks stay blocked. Suppose a teammate has written a function but left its task open, while a test-file task depends on it. The remedy begins with checking whether the work is actually done. After that, you either update the task status manually or tell the lead to nudge the teammate.

The third kind occurs at shutdown. A teammate doesn't drop what it is doing, and it completes its current request or tool call before it shuts down. That can take time, and slow shutdown is one of the current limitations of agent teams.